**What is Claude for financial services, and is it only for banks?**

It is not limited to banks. Claude for financial services is Anthropic's offering for financial institutions, and Anthropic names four segments it serves: banking, insurance, asset and wealth management, and fintech. An insurer, a wealth manager or a fintech company falls within its intended audience just as a bank does. As for purpose, Anthropic says Claude helps leading institutions in these segments improve two things: how they serve clients and markets, and how they manage risk. Anthropic presents the offering under the line "Your financial competitive edge, from signal to decision."